The data handling statuses of Claude's Messages API number two, and their wording differs. HIPAA is marked with the single word "Eligible" and has no accompanying details. Zero data retention is marked "Eligible (restrictions apply to Covered Models)", and its details describe the scope as standard API calls for generating Claude responses. Both statuses refer to `/v1/messages`, the endpoint through which the Messages API gives direct prompting access to Claude models.